**Federation rules on shared issuers**

Well-known shared issuers are GitHub Actions, GitLab, Buildkite, Terraform Cloud and Google. A Claude API federation rule (beta) on any of them must constrain tenant identity in its match conditions. Three methods satisfy the requirement: an identity-bearing claim, a tenant-pinning subject prefix such as `repo:YOUR_ORG/...`, or a CEL condition that references one of those identity claims, for example `claims.repository_owner`. The requirement applies when you create the rule with `POST /v1/organizations/federation_rules`.